The Scientific Problem Selection skill is installed in Claude Code with two plugin commands, run in this order:

```
/plugin marketplace add anthropics/life-sciences
/plugin install scientific-problem-selection@life-sciences
```

The first command adds the `anthropics/life-sciences` plugin marketplace. The second installs `scientific-problem-selection` from it. The skill is a systematic workflow that guides scientists from initial ideation through project execution.